**Telemetry destination failures in the Claude apps gateway**

A telemetry destination is an endpoint listed under `telemetry.forward_to` in the Claude apps gateway's `gateway.yaml`, to which the gateway relays OTLP (OpenTelemetry protocol) exports. When a destination fails, any export that didn't reach it is dropped, because the gateway has no buffer, makes no retry, and stores no telemetry. The gateway records the failure as a warning in its log. The client that sent the export gets a success response whether or not delivery worked.